**Sticky routing in server-side fallback**

Sticky routing is the mechanism that server-side fallback on Claude Platform uses for the later turns of a conversation. Server-side fallback is the option set with the `fallbacks` request field, where a refused request is retried on another Claude model on the server side. After that other model has answered, sticky routing holds the conversation on it for the turns that follow. Claude Haiku 5.5 has no server-side fallback, so a request it declines is not rerouted this way.